Choosing a thesis project, facing a qualifying exam or preparing for a committee meeting are the moments when a graduate student is pointed to Skills 1-3, which cover ideation, risk and impact, and to Skill 9, which covers the complete workflow. Comprehensive planning is put at 2-4 weeks. Graduate students are the primary audience of the nine-skill framework offering this guidance, the scientific-problem-selection skill in the Bio-Research plugin of Anthropic's knowledge-work-plugins repository.